Developers who want Claude to have current API reference material, SDK documentation and best practices can get them from one open-source package that spans eight programming languages. Anyone working in Claude Code already has it, because it ships there as a bundled Skill. Another route is to install it from github.com/anthropics/skills, the repository where Anthropic publishes open-source Agent Skills. The package is named the Claude API skill.